The `cursor_position` member of Claude's computer use toolset (`computer_toolset_20260801`) asks the application where the cursor currently is. Claude sends it with an empty input:

```json
{
  "type": "tool_use",
  "id": "toolu_01Ekh3vqB6yTs2mNc4Rw8pLd",
  "name": "cursor_position",
  "toolset_name": "computer",
  "input": {}
}
```

The application answers with a short text result that gives the position, for example `X=512, Y=384`. Those numbers are in screenshot pixels, meaning the pixel space of the full-display screenshots that the application returns to Claude.